A strategy analyst at a regional department store has been asked whether any serious companies already run shopping or merchant assistants on Claude, and in which industries. Anthropic's article "Building commerce agents with Claude" answers this with testimonials from companies that serve shoppers, travelers, subscribers and merchants and that build and run agents on Claude. The voices include Intuit, Klaviyo, Wix, Zomato and Square, plus a testimonial about Penny, an AI assistant for booking trips; Priceline is named in the same article as an enterprise customer. Statements from Visa and Accenture, which Anthropic lists among its solutions and ecosystem partners, appear alongside them. The analyst should present these as the companies' own claims, made as Anthropic launched its commerce blueprint, a repository containing working shopping and merchant agents.